An authorization server that receives an agent ID, a tenant ID of `default` and a workspace ID of `default` from a self-hosted Claude Managed Agents deployment is looking at a workload authorization grant. Those two `default` values are fixed in the documented grant setup. The identity presented is the agent's own rather than a person's. Any scope or `aud_tenant` value (the authorization server tenant) in the grant comes from what was set on the `wag` vault credential.